**OpenTelemetry export in the Claude Agent SDK**

The Claude Agent SDK can send OpenTelemetry traces, metrics, and log events to an observability backend. Any backend works as long as it accepts the OpenTelemetry Protocol (OTLP), so the destination can be a hosted observability platform or a collector you run yourself. The exported data answers four questions about agents in production: which tools they called, how long each model request took, how many tokens they spent, and where failures occurred. Traces are in beta.